**A migrated project that waits before reaching the account**

Up to 30 days can pass before a project migrated from a cloud provider setup of Claude Desktop reaches the user's Claude account. The delay lets the word-for-word memory copy finish first, so the project arrives with its memory and the copied notes, except in a HIPAA-ready organization, where that memory isn't sent. It applies on Claude Desktop 6.6395.0 or later, with Anthropic's memory migration on for the organization and the user's Claude Enterprise memory setting on. The project move itself comes from having **Chat and Cowork unified** on.